Helen teaches nursing courses and already has a Claude subscription on the Pro plan. She would like help building lecture slides, but first she wants to know two things. Does she have to sign up for a second account, and which allowance does the slide work draw on?

Anthropic's changelog answers both questions about Claude for PowerPoint: "It uses your existing Claude account and its usage limits." Helen uses the Claude account she already has, so she needs no separate one. The usage limits, meaning the caps on how much that account can use Claude, are also the ones that apply in PowerPoint.

When Helen builds lecture decks with Claude for PowerPoint, that work falls under the limits of her Pro account, and she can plan a heavy week of slide building with those limits in mind.